At a shipping brokerage on Claude Enterprise, the in-house AI security server spots prompt-injection text in pasted emails. It only sees logs the next morning, long after Claude has answered. The developer wants its verdict to arrive first.

Inference hooks do that. Released in beta for Claude Enterprise organizations on August 5, 2026, they let an organization point Claude at its AI security server. Each governed prompt across claude.ai, Cowork and Claude Code is held until the server returns an allow or deny verdict, and inference proceeds only after that step.

Three properties help the integration. Requests to the server are signed. Failure handling is configurable, so the brokerage decides what happens when a check fails. Every denial is recorded in the compliance Activity Feed, so blocked prompts can be reviewed there.